An event-ticket refund agent has stalled twice this week with the same stop reason, `requires_action`, yet the causes were different, and its developer wants to know when her code must step in.

On a self-hosted Claude Managed Agents server, that value means the session paused for a tool call. When the call is to a custom tool, or is a request to confirm a tool call, nothing but her code can answer it.

A tool executed by a worker, such as `bash`, is the other case. These calls usually don't pause anything. A pause occurs only after no worker has taken the call for about 3 minutes, and it lasts until a worker returns the result. Her code has no reply to give. It should hold the event stream open, and the turn continues once a worker runs the call.